**Telling which Claude Desktop session triggered a policy event**

A collector entry about a missing policy limit identifies both the kind of session and the specific session involved. The value `cowork` means a session in the Claude tab, while `code` means a Code session, and either one appears in the attribute named `tab`. The ID that Claude Desktop assigned to the session that received Claude Code's answer is in `session_id`. Both attributes travel on Claude Desktop's `desktop_local_policy_check_failed` event.